One accountant at a construction firm has worked out a good way to compare budgeted costs with actual costs. Her manager would like the other four people on the team to do it the same way next quarter, without borrowing her notes each time.

In the Claude for Excel and Claude for PowerPoint add-ins, the feature for this is skills. Anthropic describes skills as turning complete workflows into a one-click action. When someone on a team figures out the right way to run a variance analysis, which is the accountant's comparison, saving it as a skill makes that process instantly repeatable for the future. Anthropic gives a slide example too: composing a client deck using the firm's template.

For the manager, the step is to have the accountant's process saved as a skill, so the workflow can be run again as a one-click action.